After a week-long trial of Claude Gateway, Ben, a graduate research assistant, wants to remove everything. He flipped the safety setting in his variables file and ran the teardown straight away, yet Terraform still refused to delete the database.

The Claude Gateway Terraform (Cloud Run) example in the anthropics/claude-code repository sets `deletion_protection`, a variable that defaults to `true`, on Cloud SQL and Cloud Run to block accidental deletion. The provider checks the value in state, not in config, so editing the file alone leaves destroy refusing. An apply has to record the change first:

```hcl
deletion_protection = false
```

```bash
terraform apply
terraform destroy
```

Ben runs the apply, then the destroy. He should expect the destroy to stop at the VPC network, because the Private Services Access peering is intentionally left in place and has to be deleted manually.